Before a user signs in, the standalone Claude Code command-line tool set up for Claude for Government makes no background connections for release notes, update checks, or the official plugin marketplace. A reviewer watching the tool's traffic at that stage can trace this behavior to one place: the managed settings that connect Claude Code to Claude for Government, which switch those background connections off.